A wedding caterer tells Claude mid-conversation that the tasting moved to Friday, then wonders whether he should finish the chat with a recap so that the change sticks. With Claude's memory turned on, no recap is needed. Claude saves memory as a set of individual topics while he chats, rather than summarizing conversations after they end, so his next conversation already knows the new date.

Claude saves on its own. When a detail matters, such as a supplier's cutoff day, he can also tell Claude to "remember this" to save it directly. He can review and edit what is saved any time in Settings. Memory is on by default for Free, Pro, Max, and Ultra plans; on Team and Enterprise plans, owners control whether it is available.